**A 400 error on session creation or update with web tools**

When creating or updating a Claude Managed Agents session returns a 400 error in a cloud environment with `limited` networking, compare two lists. An enabled web tool (`web_search` or `web_fetch`) may name a domain in its `allowed_domains` that the environment's `allowed_hosts` does not cover. Two fixes work: remove that domain from the tool's list, or extend the environment's `allowed_hosts` to include the host. Managed Agents uses the beta header `managed-agents-2026-04-01`.